**Questions from a team adopting Claude Design**

*What does Claude Design give us that a written description doesn't?*
It gives you something to click. You describe the feature in a conversation, Claude builds a prototype, and your team opens it and tries it, which makes the idea easier to judge. If Claude has your design system, the prototype is made of your own components, including the product's real buttons and forms.

*What is a design system here, and do we need one?*
It is a single place in Claude for your colors, type and components. Setting one up is the recommended way to get prototypes that match the product.

*Does a design system synced from our code keep itself current?*
It holds a copy of the components from the most recent sync. When the component library changes, refresh it: sync again after each release so that Claude builds with the updated library.

*Is it worth using for tools that only our staff see?*
Yes. Admin panels, moderation queues and similar internal tools are a good fit. People can click through and see whether the steps work while the screens are still unpolished.

*Can we make small edits ourselves?*
You can work directly on an artboard, the area of the canvas that holds one screen. Clicking selects an element, double-clicking text lets you retype it, and dragging moves things. The toolbar adds text, notes, shapes and new artboards, and Properties displays the settings of whatever element is selected.